# Worked Example: Is This `BetaFederationRuleMatch` Specific Enough?

An administrator is about to create a federation rule in the Claude API with `POST /v1/organizations/federation_rules`, using an OAuth access token with the `org:admin` scope. Among the objects used with these beta endpoints is `BetaFederationRuleMatch`, which decides whether an incoming JWT (JSON Web Token) qualifies for a rule. The object must include at least one of `subject_prefix`, `claims` or `condition`, and some values do not count. The administrator checks five drafts.

| Draft match | Meets the requirement? | Reason |
|---|---|---|
| Only `audience` | No | `audience` alone is not sufficient |
| Only `subject_prefix` set to `*` | No | A wildcard-only value does not count |
| Only `claims`, holding just an `iss` entry equal to the issuer's own `issuer_url` | No | That entry narrows nothing |
| Only `condition` | Yes | `condition` is one of the three qualifying fields |
| `audience` plus a `subject_prefix` that is not wildcard-only | Yes | The `subject_prefix` satisfies the requirement |

The administrator keeps the last draft. When a JWT arrives, both `audience` and `subject_prefix` must pass, because every populated field is checked. The `claims` and `condition` fields were left out, so they are skipped.

Naming a service account is the job of a separate object, `BetaServiceAccountTarget`, which binds to a fixed service account by its ID. After creating the rule, the administrator can list the organization's rules with `GET /v1/organizations/federation_rules`, which needs an `org:admin` token as well.